Agent view in Claude Code lets you run and track several sessions on your own machine. It suits work that needs tools or services only your machine can reach. Projects, in public beta on Pro, Max, Ultra, Team, and Enterprise plans, start from a different default: Claude coordinates tasks from one conversation and runs each as a thread, which is a cloud session unless you let Claude run it on your computer.